The first request in a test of a Claude API caching change meets a cold cache, so measurement should begin with the second request. The sample also has to be sent sequentially, one request after another. Measured any other way, the 1.25x writes can dominate the total and a change that saves money appears to cost more. The condition these two steps create is called a warm cache, and validating a prompt caching diff depends on it.